**I just got named a "tenant administrator" for our agency's Claude for Government rollout. What is the tenant admin portal actually for?**

The tenant admin portal in Claude for Government is where you manage whatever applies across every team in your agency that uses the service. Your tenant is the agency's overall deployment, and it contains organizations. At the tenant level you handle identity and sign-in, the routing of users into organizations, how seats are distributed, spend caps, and product settings that hold tenant-wide. A useful test is scope: if a decision affects the whole agency, such as how people sign in or how much each organization may spend, it belongs in this portal.